A logistics firm's route optimizer takes minutes to run, and Tomasz, who wraps it in a Model Context Protocol (MCP) server, has been inventing his own "still busy" and "done" replies for clients that check in.

The MCP Tasks Extension (SEP-2663, created 2026-04-27, Final) standardizes those replies. A task is an asynchronously processed `tools/call`, and clients poll it with `tasks/get`. On each poll, the server MUST check the task's status and return a `Task` object with that status:

- `working`: no extra payload.
- `input_required`: adds `inputRequests`, the outstanding requests to the client.
- `completed`: adds `result`, holding the final result.
- `cancelled`: no extra payload.
- `failed`: adds the error that occurred during execution.

`failed` is reserved for JSON-RPC errors; a tool result with `isError: true` counts as `completed`. SEP-2663 records the accepted design, and the current MCP specification is authoritative.